The zoom-cobrowse-sdk skill is a reference skill for the Zoom Cobrowse SDK on the web. It ships in the partner-built Zoom plugin in Anthropic's knowledge-work-plugins GitHub repository. It does not serve as a starting point. Its description says to use it after routing to a collaborative-support workflow, once that workflow is clear and implementation detail is needed. The topics it names are browser co-browsing, annotation tools, privacy masking, remote assist and PIN-based session sharing.